**A helper of ours is annotated to take `ModelInfo`. If the lookup that feeds it moves to the beta Models methods, does the annotation still match?**

No, update it. In the Claude SDKs for API version `2026-10-21`, the beta Models methods (such as those on `client.beta.models`) return `BetaModelInfo`, while the non-beta methods return `ModelInfo`. A Models call that needs a beta header has to move to the beta namespace, so its result type changes with it.

Ruby spells the two classes with their modules: `Anthropic::Beta::BetaModelInfo` comes from `client.beta.models`, and `Anthropic::ModelInfo` comes from `client.models`. Check variables, function signatures and class checks that name the type. Calls that stay on the non-beta methods keep returning `ModelInfo`.